**New to this. Sessions on my Claude Code self-hosted runner get stuck on "Please tell me who you are". What's missing?**

Git has no identity, so `git commit` fails and sessions can't make progress. If you aren't using `--configure-git`, which makes the runner write an identity for you, ship one in the image. Set it system-wide in the Dockerfile so it applies whichever user the runner process runs as:

```dockerfile
RUN git config --system user.name "Claude" && \
    git config --system user.email "noreply@anthropic.com"
```

Your own bot's name and email work just as well, because the runner doesn't override these values. Self-hosted environments are in public beta and available on Team and Enterprise plans.